**Q: Message threads on Microsoft Foundry: supported? And can I pair a thread with `fallbacks`?**

Threads are supported there, in beta. Message threads use the beta `message-threads-2026-08-12` and are offered on three platforms: the first-party Claude API, Claude Platform on AWS and Microsoft Foundry. Amazon Bedrock and Google Cloud Vertex AI do not support them.

The pairing is more restricted. Server-side `fallbacks` used with a thread are documented for the Claude API only, so thread support on Foundry or on Claude Platform on AWS doesn't tell you that the combination works there. If your design needs both a thread and server-side `fallbacks`, build it on the first-party Claude API.